**Q: Claude Code registration command for the Managed Agents MCP server?**

Run this from the `managed-agents/mcp-server-typescript` quickstart in Anthropic's claude-quickstarts repository:

```bash
claude mcp add managed-agents -- bun --env-file="$PWD/.env" run "$PWD/src/server.ts"
```

This registers the server under the name `managed-agents` over stdio, the local transport in which Claude Code spawns `src/server.ts` as a subprocess. Bun runs the file, and the `--env-file` flag points it at the quickstart's `.env`, where `CLAUDE_ENVIRONMENT_ID` was saved during the one-time setup. To test it, ask in a new chat: *"list my managed agents, start a session with the first one, and relay this message to it: hello."*